Once a program started by a Claude Code mod is running, its actions lie beyond both content rules and file rules, and a content rule catches nothing but the plain form of a command. Rules for `PowerShell` work differently again. Instead of being matched, they cause a process to be treated as unreadable if the program is PowerShell or if Bash is absent. These limits apply to a mod's file and process calls, for example `$.process.spawn`, under the `hipaa-default` mod for HIPAA organizations.